Using net income where unlevered free cash flow belongs is one way a Discounted Cash Flow model goes wrong. Others include discounting at a rate that does not match the cash flows (unlevered FCF takes the weighted average cost of capital, WACC), setting terminal growth above long-term GDP growth, leaving a cyclical company's earnings unnormalized, and forecasting high growth with no matching CapEx or net working capital investment. `valuation-methodologies.md`, from Anthropic's initiating-coverage skill for equity research, lists these as its five common DCF pitfalls.